**Fields of the example action instance**

The example action instance in the Actions Specification (v2) of the Claude Agent SDK email-agent demo has eight fields: `instanceId`, `templateId`, `label`, `description`, `params`, `style`, `sessionId` and `createdAt`. An action instance is a template that the agent has filled in for one specific operation. In the TypeScript example, the ID is the prefix `"act_"` plus `generateId()`, and the creation time comes from `new Date().toISOString()`.

```typescript
{
  instanceId: "act_" + generateId(),
  templateId: "send_payment_reminder_acme",
  label: "Send payment reminder to ACME Corp for Invoice #2024-001",
  description: "Invoice #2024-001 ($5,000) is 15 days past due",
  params: {
    invoiceNumber: "INV-2024-001",
    amount: "$5,000",
    dueDate: "December 15, 2024",
    daysPastDue: 15
  },
  style: "primary",
  sessionId: currentSessionId,
  createdAt: new Date().toISOString()
}
```